Forwarding a contract summary to someone outside the legal-privileged circle, such as a vendor, a counterparty or a business stakeholder, calls for two steps first. The work-product header at the top of the summary should be removed, and the sender should confirm which marking is correct for the jurisdiction and the matter. Both reminders are written as a comment into the summary template used by `stakeholder-summary`, the skill in the commercial-legal plugin of Anthropic's claude-for-legal repository that condenses a contract review for non-lawyers.